**I've always treated the API key as the caller. In Claude's Usage and Cost Analytics API, some of my keys show a person as the `actor` and others show the key. Which is right?**

Both are, depending on the key type. The `actor` dimension in this beta API names who a request is attributed to. Personal keys and service account keys act as the user or service account they're linked to, so that identity appears as `actor`. Workspace keys (legacy) have no linked identity, which makes the key its own `actor`.

In all three cases `api_key_id`, a dimension that applies to Claude Console organizations, holds the key's ID. Group by both `actor` and `api_key_id` to see the identity and the key side by side.